Sofia's React app receives little chunks of markup from Claude, one for each design option, and her cards display them as raw text full of angle brackets. She wants them drawn as real mockups, and she is wary of injecting generated markup straight into the page.

The AskUserQuestion HTML previews demo for the TypeScript Claude Agent SDK (anthropics/claude-agent-sdk-demos) shows a pattern for this. With `previewFormat: "html"` set for the `AskUserQuestion` tool, which Claude uses for clarifying questions, an option can carry an HTML fragment in `opt.preview`.

In the demo, the React component `QuestionView` in `client/App.tsx` renders `opt.preview` with `dangerouslySetInnerHTML`, so the browser draws the fragment as HTML. The preview HTML is sanitized with DOMPurify. Sofia should copy both halves: DOMPurify to clean the fragment and `dangerouslySetInnerHTML` to display it. `QuestionView` is the component to read for the full preview rendering.